**Design note: task budgets across Java, PHP, C# and Go services**

This note covers services that run Claude Opus 5.6 agent loops on the Messages API with task budgets (beta header `task-budgets-2026-03-13`). A task budget is an advisory token allowance covering thinking, tool calls, tool results and output for a whole loop.

**Field names.** The SDKs spell the fields according to language:

| SDK | Container | Budget | Total |
| --- | --- | --- | --- |
| Python | `output_config` | `task_budget` | `task_budget.total` |
| Java, PHP | `outputConfig` | `taskBudget` | `taskBudget.total` |
| C#, Go | `OutputConfig` | `TaskBudget` | `TaskBudget.Total` |

**Caching policy.** Each service fixes its budget on the first request and leaves it unchanged afterward. The countdown marker that the model reads is added by the server per request and doesn't match from one request to the next. A client that reduces `task_budget.remaining` on every follow-up would invalidate prompt cache prefixes holding that value, so services leave pacing to the server-side countdown.

**Expected behavior.** Thinking tokens are charged to the budget. Adaptive thinking, where Claude determines how much to think, therefore tapers on Claude Opus 5.6 as the allowance runs down.

**Scope.** The design applies only to direct Messages API calls. Claude Code, Cowork and Claude Managed Agents have no task budgets, and a service moved to Managed Agents would limit spend with session budgets.